**We run self-hosted environments for Claude Managed Agents. How do we limit which domains the web search and fetch tools can hit?**

Do it on the agent's tools. In the Claude Managed Agents beta, self-hosted environments place no limit on `web_search` or `web_fetch`, and the same holds for cloud environments with `unrestricted` networking. To narrow these tools, set `allowed_domains` or `blocked_domains` on the relevant tool's entry in the agent toolset. Java and PHP spell those fields `allowedDomains` and `blockedDomains`, while C# and Go use `AllowedDomains` and `BlockedDomains`. The environment-level `allowed_hosts` list constrains the two tools in cloud environments with `limited` networking.